Who obtains and renews the credentials when Claude calls a remote Model Context Protocol (MCP) server that demands OAuth? With the beta MCP connector in the Messages API, the developer does both. The OAuth flow has to be complete and the access token in hand before the request is sent, and the application refreshes that token whenever needed. It travels in the server's entry in `mcp_servers`, under `authorization_token`:

```json
{
  "mcp_servers": [
    {
      "type": "url",
      "url": "https://example-server.modelcontextprotocol.io/sse",
      "name": "authenticated-server",
      "authorization_token": "YOUR_ACCESS_TOKEN_HERE"
    }
  ]
}
```